**Q: Our support-bot eval (Claude API) dropped from 7.8 to 7.1 "overall quality" after a prompt edit, and nobody can say what got worse. I always thought one headline number was the cleanest design. What should we change?**

The single blended number is why you can't diagnose the drop. Break it into atomic checks, meaning one metric for each independent property, such as `{correct, formatted, concise}`. A regression then shows up in a specific column, and you can see whether answers became wrong, malformed or wordy.

Besides being diagnostic, atomic checks are more reproducible and easier to calibrate than a holistic score. When an LLM judge does the scoring, prefer a separate judge call for each property over one call that rates everything.